**Q: I'm new to building with Claude, and my impression is that how I word a prompt really affects the results. Is that right, and does the Anthropic Console help with it?**

You have it right, according to Anthropic. In announcing the upgraded Anthropic Console, the company said prompt quality plays a significant role in how successful a model's responses are for a given task. Anthropic also said the Console streamlines AI development with tools to write, evaluate, and optimize prompts more efficiently. Those tools include the Workbench for writing prompts, automatic prompt generation, evaluation of model responses, and automatic prompt improvement.